**Q: I added a `hard_deny` line to `autoModeRules` in Claude Desktop on 3P to stop Claude from using one tool. That guarantees the tool is blocked, doesn't it?**

No. In Claude Desktop on 3P (third-party mode), `autoModeRules` is not a boundary, because a model applies its rules. That holds for `hard_deny` too, the list of actions that Auto mode blocks even when the user asked for them. It is the stronger of the two deny lists, since an `allow` line can never overrule it, but a model still does the applying.

When you need a tool blocked for certain, use the `disabledBuiltinTools` key. Keep `autoModeRules` for telling Auto mode what your organization trusts and for adjusting what it blocks and allows.